`SDKResultMessage`, the final result message of the TypeScript Agent SDK, has a success arm and an error arm that share a set of required fields. Whichever `subtype` arrives, the message includes the eleven fields below. Note that `stop_reason` can be `null` and that `modelUsage` is keyed by model name.

```typescript
uuid: UUID;
session_id: string;
duration_ms: number;
duration_api_ms: number;
is_error: boolean;
num_turns: number;
stop_reason: string | null;
total_cost_usd: number;
usage: NonNullableUsage;
modelUsage: { [modelName: string]: ModelUsage };
permission_denials: SDKPermissionDenial[];
```